**Q: Is the Claude for Nonprofits plugin a one-off? And why does Anthropic bother with nonprofits at all?**

Anthropic said on October 26, 2026 that the plugin is the first of several releases it will continue to build with nonprofit organizations, and it invited nonprofits to say what would help their teams most and whether they want to help shape upcoming releases. On motive, Anthropic pointed to its status as a public benefit corporation. It said this gives it a responsibility to make sure its products are accessible and useful to organizations working on the world's hardest problems.